One word, BEAT, INLINE or MISS, gives the verdict on a quarter at the start of the earnings update. Under it, two rows cover revenue and adjusted earnings per share, each with columns for reported, estimate and variance, the variance stated both in dollars and as a percentage. Three takeaways of one sentence apiece, bulleted with the ■ character, close the block. This is the page 1 quick summary box from the earnings-analysis skill's template in Anthropic's anthropics/financial-services GitHub repository.